**Q: Is `Anthropic(open_telemetry={"tracer_provider": provider, "content_mode": "content"})` the right shape for using my own provider and recording content?**

Almost, but `content_mode` is in the wrong place. In the Anthropic Python SDK it is nested under the `traces` key and does not belong at the top level of `open_telemetry`. The `tracer_provider` key does sit at the top level. One client can take both settings together:

```python
from anthropic import Anthropic

client = Anthropic(
    open_telemetry={"tracer_provider": provider, "traces": {"content_mode": "content"}}
)
```

In this code, `provider` is the OpenTelemetry tracer provider you created, for example a `TracerProvider()` from `opentelemetry.sdk.trace`. The client uses that specific provider, and `"traces": {"content_mode": "content"}` tells it to record content.